The Anthropic–BCI webinar on Claude's Financial Analysis Solution, presented with British Columbia Investment Management Corporation (BCI), included live demonstrations of remote terminal capabilities. Listed under the topic "Remote terminal mastery," these demonstrations showed the generation of comprehensive Excel models, presentations and expanded analytical outputs. Anthropic calls the capabilities advanced, and the webinar is available on demand.